# Five mistaken assumptions when moving Claude workloads off Amazon Bedrock

Claude Platform on AWS and Amazon Bedrock both offer Claude through an AWS account, but Anthropic operates the first and AWS the second. Teams that treat them as interchangeable can carry over beliefs that do not hold.

**"AWS still processes our inference data."** That describes Bedrock, where AWS is the data processor and Anthropic retains neither inputs nor outputs. After migration to Claude Platform on AWS, Anthropic processes inference data as an independent data processor.

**"Zero Data Retention is on from the start."** Zero Data Retention (ZDR) is an Anthropic program that does not apply on Bedrock and is opt-in on Claude Platform on AWS. It works as it does for the first-party Claude API: the organization asks its Anthropic account representative. Production workloads that rely on retention guarantees should wait until ZDR is confirmed as enabled.

**"Once enabled, ZDR covers every model."** Its coverage must be verified for the specific models in use. Covered Models, Claude Opus 5.6 among them, require 30-day data retention unless the organization qualifies to run them under ZDR. Staying on Bedrock does not avoid the Covered Models retention requirement, which applies on both platforms.

**"Our pricing deal comes along."** Negotiated discounts and AWS Marketplace private offers are not transferred automatically between the two offerings. Terms for Claude Platform on AWS are arranged with the Anthropic account representative.

**"Every Claude API feature is guaranteed on launch day."** Access to new models and features is typically same-day, and the `anthropic-beta` header unlocks more Claude API beta features than Bedrock offers. Both benefits are bounded by the documented feature limitations of Claude Platform on AWS.